**Grafana's dashboard version endpoints**

`GET /api/dashboards/uid/{uid}/versions` returns a Grafana dashboard's version history and takes the params `limit` and `start`. Adding a version, as in `GET /api/dashboards/uid/{uid}/versions/{ver}`, returns that version's full JSON. `POST /api/dashboards/uid/{uid}/restore` restores a version with this body:

```
{"version": N}
```

The grafana-api skill reference in Anthropic's claude-tag-plugins repository notes that the restore endpoint is present in Grafana source but not on the public Dashboard Versions docs page.